**Q: Claude Tag can't reach our repos, and the Git providers page says "Needs permissions" where I expected "Connected." What's it waiting for?**

It's waiting on a GitHub organization owner. At `claude.ai/admin-settings/source-control`, a Claude GitHub App installation with a pending request shows **Needs permissions** in the **GitHub** section. Clicking **Review permissions** opens the approval on github.com.

This is the first thing to check when Claude can't reach a repository, because the GitHub organization that owns the repository should show **Connected**. Once it does, move on to confirming that the repository appears in the **Claude's access** table on the channel's page in Claude Tag admin settings.